Subclasses of `Anthropic.APIError` signal that the Anthropic TypeScript SDK either could not connect to the Claude API or received a 4xx or 5xx response from it. Two properties describe the response: `status` holds its status, and `headers` holds its headers. If no response arrived, each of them is `undefined`, which is why header lookups use optional chaining.

```typescript
import Anthropic from "@anthropic-ai/sdk";

const client = new Anthropic();

try {
  await client.messages.create({
    max_tokens: 1024,
    messages: [{ role: "user", content: "Hello, Claude" }],
    model: "claude-opus-5-6"
  });
} catch (err) {
  if (err instanceof Anthropic.APIError) {
    console.log(err.status, err.headers?.get("retry-after"));
  }
}
```